**Item limit on Get Cost By Dimension array filters**

`actor_ids[]`, `actor_types[]`, `agent_ids[]`, `api_key_ids[]`, `claude_project_ids[]`, `claude_tag_categories[]`, `claude_tag_user_ids[]`, `context_windows[]`, `deployment_ids[]` and `environment_ids[]` are array filters on the Claude API's beta endpoint `GET /v1/organizations/analytics/cost`. Each of them accepts at most 100 items (`maxItems: 100`). The cap is set on each filter individually, so `agent_ids[]` and `api_key_ids[]` each have their own maximum of 100.